Position in the response is an unreliable way to find Claude's search request, since another block may come ahead of it. Code using the Anthropic Python SDK should scan `response.content` by type and fall back to `None` when nothing matches. After a `None` check, it runs the search on the block's `input["query"]` and returns the citable `search_result` blocks with `tool_use_id=tool_use.id`. The block being looked for is the `tool_use` block.

```python
tool_use = next((block for block in response.content if block.type == "tool_use"), None)
if tool_use is not None:
    query = tool_use.input["query"]
```